**Our admin controls plugins and Marketing hasn't shown up for me. Am I stuck until it does? I wanted Claude Cowork to draft a campaign.**

No, you can go ahead. The Marketing plugin is a starting point: it ships with /draft-content and other content-production skills, which are already structured to write from a brief and hold a voice guide. When an admin manages plugins and this one isn't available yet, skip that step. The on-brand content prompt works without it:

```
Draft the content set for this campaign: a blog post, landing page copy, a three-email sequence, and ad copy in three lengths. Hold our voice and the approved messaging exactly, and note anywhere the brief was thin so I know what to fill.
```

Point Claude Cowork at a folder holding your brief and brand guidelines, then paste that in.